**Q: My message box used to let me pick "Chat" or "Cowork" and now those options are gone. Did something break?**

Nothing broke. When the "Chat" and "Cowork" options disappear from your message box, you have the new Claude experience, which combines chat and Claude Cowork into one. It's rolling out to Pro, Max, and Ultra plans. On Team plans (where it's in beta) and on Enterprise plans, it's available where Chat and Cowork unified is turned on. One practical effect: some steps in instructions for Cowork features, such as computer use, may look different from what you see on screen. The Help Center article "Claude Cowork and chat are one Claude" explains the change.